**Reviewing our TypeScript response reader before we switch to Claude Opus 5.6. What assumptions about structured outputs should I hunt for?**

Three are worth searching for. The first is code that expects the JSON in the first `text` block. On Claude Opus 5.6 an earlier block can contain unfinished JSON, so read the output from the last `text` block.

The second is code that depends on field position. Optional fields can arrive in any order, and so can every field of a strict tool's input, so look values up by key.

The third is a parse call with no error handling. In the TypeScript SDK, and in the Python SDK too, `client.messages.parse()` can raise a JSON error, so catch it.